**As an admin, if I ship a typo in one key of our Claude Code managed settings, does the entire policy stop being enforced?**

One invalid entry doesn't switch off the policy. Managed settings are the settings your organization deploys through a `managed-settings.json` file, an MDM policy, or server-managed settings. When they contain invalid entries, Claude Code continues to enforce the rest of the file. Some keys fall back to a stricter value until you fix them, so developers may find behavior tighter than you intended in the meantime.

That holds for bad entries inside a document that still parses. A managed settings document that isn't valid JSON is a separate case with its own handling, so don't assume the same outcome when the typo breaks the JSON syntax itself.